**Roles accepted for user profile credentials, by credential owner**

User profile management on Claude Platform, meaning the creation and upkeep of the `uprof_` records that stand for end customers, checks a role that depends on who owns the credential.

- A person's credential requires the developer, admin, owner, or primary owner role, held in the organization.
- A service account's credential requires the developer or admin role, held in either the organization or the workspace.

These rules cover creating and managing profiles. Sending a profile's ID on a request works with any credential from that organization that can call the Messages API.